Mei-Lin administers her company's CI pipelines. She wants a Claude Code job that never stops to ask a question and that refuses anything she hasn't already approved.

The `dontAsk` permission mode is built for locked-down CI runs like hers. When she passes `--permission-mode dontAsk` to `claude -p`, Claude Code's non-interactive mode, every call that would otherwise show a permission prompt is denied. She names the tools the job does need with `--allowedTools`:

```bash
claude -p "Find and fix the bug in auth.py" --permission-mode dontAsk --allowedTools "Read,Edit,Bash"
```

Two exceptions matter for her review. Most calls covered by `--allowedTools` entries still run, but some are denied anyway, so a listed tool isn't guaranteed to work in every case. In the other direction, a mod installed in Claude Code can still approve some of the calls that `dontAsk` would deny.